**Q: To be extra safe, I was going to have my Claude Code hook print a JSON decision and also exit with code 2. Good idea?**

Pick one method instead. A Claude Code hook should use a single signaling approach: either exit codes alone, or exit 0 with a JSON object printed to stdout for structured control.

Exit codes fit a hook that only needs to block or stay silent, with code 2 as the block signal on events that can be blocked. JSON fits a hook that needs more, such as allowing an action, escalating to the user, or ending the turn with a message. In that case, exit 0. Mixing the two can change the outcome: when a hook exits 2 and also sets `continue: false`, the result can differ from what exit 2 normally does for that event.